# Looking for a setting to run a Claude task locally or in the cloud

Someone on a Pro, Max, or Ultra plan who searches Claude's settings for a choice between running a task on their own machine and running it in the cloud won't find one, because those plans don't offer it. If the message box shows no separate **Chat** and **Cowork** options, the two experiences are merged, and any task begun in a conversation executes in the cloud, whether it was started in Claude Desktop, a browser, or the mobile app. That is how Cowork places tasks in the combined experience.